**Decision guide: does "Claude Code Live" answer your question about Claude Code?**

Anthropic offers an on-demand technical session titled "Claude Code Live: Origin story, live demos, & best practices." Matching your question to its announced content shows whether it fits.

*You want to know where Claude Code came from.* The webinar addresses this directly. Its page calls Claude Code Anthropic's first AI agent, and the session covers the origin story and the process by which it was developed. The account comes from Claude Code's creators, who take viewers behind the scenes and describe the challenges they overcame.

*You already have a development workflow and want to add Claude Code to it.* Best practices for bringing Claude Code into existing development workflows are one of the three topics that Anthropic lists for the session.

*You want to see Claude Code run on real code.* A live demonstration shows Claude Code working with real-world codebases, and the demos are meant to show how to use it in such codebases.

*You care about who is speaking.* The featured speakers are Boris Cherny (Head of Claude Code), Cat Wu (Head of Product, Claude Code) and Cal Rueb (Member of Technical Staff), all at Anthropic.

*You are concerned about timing.* Although "Live" appears in the title, Anthropic lists the webinar as available on demand.